**MCP Registry: preview status**

The MCP Registry, the registry for Model Context Protocol (MCP) servers, is currently in preview. Until it reaches general availability, breaking changes may occur and its data may be reset. Anyone who publishes a server to it or builds on it should keep both possibilities in mind. Problems with the registry are reported on GitHub, in the issue tracker at https://github.com/modelcontextprotocol/registry/issues.